**`max_list_cost` inside a session `budget`**

`max_list_cost` holds the amount and currency of a session's `budget` in Claude Managed Agents (beta, header `managed-agents-2026-04-01`). The `budget` is an optional, hard cap on the session's spend at list prices. `currency` accepts only `USD`, and `amount` counts cents. The cap has to be part of the CreateSession request, since it cannot be added afterward.

```json
{
  "agent": "agent_abc123",
  "environment_id": "env_abc123",
  "budget": { "type": "limit", "max_list_cost": { "amount": "2500", "currency": "USD" } }
}
```

This session is capped at $25.00.